**Q: Is there something in Anthropic's small-business plugin that spells out what can go wrong when screening job applicants?**

Yes. The hiring-screener skill, part of Anthropic's small-business plugin in the anthropics/knowledge-work-plugins GitHub repository, has a reference file for this at `small-business/skills/hiring-screener/reference/gotchas.md`. It lists failure modes that lead to one of three outcomes: an unfair shortlist, an indefensible shortlist, or a candidate experience that costs the business owner their reputation. Each entry explains why the failure matters and shows bad and good handling. The entries include screening without a rubric, scoring something the rubric does not name, rejecting a candidate for a missing fact, inventing a rejection reason, and sending replies without the owner's approval.